**Four mistakes to avoid after correcting an MCP tunnel's domain or ID**

Correcting a stored domain or ID on a Claude Enterprise MCP tunnel ends with revoking unused credentials. When a second tunnel (the wrong tunnel) was involved, that includes comparing certificate authority (CA) fingerprints. These errors can slip into the cleanup.

**Revoking a CA on the correct tunnel.** The cleanup revokes a CA only on the wrong tunnel. Revocation has immediate effect: requests fail on each install that still relies on that CA, and they recover only when an Owner adds the CA again or it is replaced.

**Ignoring installs that are not running.** The comparison covers the corrected install plus the wrong tunnel's installs, and a stopped install belongs in it just as a running one does. Print each fingerprint using that install's own install name.

**Comparing the new fingerprint after a CA replacement.** With a server certificate that setup issues, an Owner may find the install's fingerprint revoked under **Certificates** on the correct tunnel. The fix is to replace the CA that setup created and record the old fingerprint. Both the comparison and the revocation on the wrong tunnel then use that recorded value.

**Restoring Argo CD early, or not at all.** Automated sync deploys every edit at once, so it is turned off before any value is changed. At that point `setup.skip` is also recorded and set to `false`. Both settings come back in the final step, after the unused credentials have been revoked.

On a research preview tunnel, whose page in claude.ai has a **Beta** badge, a **Beta token** or no **Connect tokens** section, this procedure needs release 3.0.0 or later.